A nonprofit's communications volunteer has a ninety-minute panel recording, shot wide and horizontal, and needs a few short pieces that suit phone screens. Watching the whole panel to hunt for highlights would take her evening. Making social clips is a key feature of the Descript plugin for Claude. It finds the strongest moments in a long recording and cuts vertical clips with captions and speaker cropping. She can point to the recording and describe the result, borrowing the wording of a suggested prompt: "Find the three best moments in this interview and make vertical clips with captions." The plugin's tool list includes one named `create_social_clips`, and its listing mentions TikTok, Instagram, and YouTube as destinations for short clips.